A service account key on Claude Platform is a Developer API key that acts as a service account and stops working when that service account is archived. When one is chosen to replace a legacy workspace key, ask an organization admin to create it. This request belongs to the second step of the replacement, creating the new key, which follows the decision on key type and precedes deploying the new key and retiring the old workspace key.